**Q: In the Zoom plugin's SaaS OAuth guide, `webhooks` is one of the required skills alongside `oauth`, correct?**

Not quite. The guide "Building a SaaS App with Zoom OAuth Integration", part of the partner-built Zoom plugin in Anthropic's knowledge-work-plugins repository, lists two required skills: `oauth` and `zoom-rest-api`. The `webhooks` skill is used, but it is not on the required list.

Three of the plugin's skills appear in total:

- `oauth` is the primary skill and covers the User OAuth authorization flow, token management and PKCE.
- `zoom-rest-api` covers the meeting and user API endpoints.
- `webhooks` covers deauthorization notifications, which tell the app that a user has revoked access.